# Migration note: moving a mode flag out of the top-level `system` field

Some Claude API agents implement a "thorough mode" by rewriting the system prompt whenever the user flips a switch. Anthropic's Python orchestration-mode example, in which the mode makes Claude delegate work to parallel subagents by default, keeps the top-level `system` field constant so the cached prefix stays intact. To adopt that design, first confirm that your model and platform support mid-conversation system messages.

**Freeze the request.** With the mode on or off, every main-loop call looks the same apart from `messages`:

```python
with client.messages.stream(
    model=self.model,
    max_tokens=64000,
    system=SYSTEM_PROMPT,  # static for the whole session
    output_config={"effort": EFFORT},
    tools=[WORKFLOW_TOOL, BASH_TOOL],
    messages=self.messages,
    timeout=REQUEST_TIMEOUT_SECONDS,
) as stream:
    response = stream.get_final_message()
```

The example uses `claude-opus-5-6` with `EFFORT = "xhigh"`. The Workflow (fan-out) tool stays in `tools` when the mode is off.

**Move the mode text into the conversation.** Append the user's input, then the notices:

```python
self.messages.append({"role": "user", "content": user_input})
self.messages.extend(self._due_system_messages())
```

The order matters twice over. A mid-conversation system message must come after a user turn, and adding it at the end leaves every cached byte ahead of it as it was.

**Send notices only when owed.** Each notice has the shape `{"role": "system", "content": ...}`. A pending exit produces `MODE_EXIT` before anything else is considered. While the mode is on, the first turn gets the full `MODE_ENTER` text, and later turns get the short `MODE_REFRESH` only when the turn counter has reached `TURNS_BETWEEN_REFRESHERS`. All remaining turns carry no system message.